`external` in `main.log` tells an administrator of Claude Desktop on third-party (3P) to fix where a missing design system plugin is stored. Move the plugin into the plugin marketplace's own repository. The `source` field for the plugin in marketplace.json names its folder, which must be in the same repository and can't be a Git submodule:

```json
{
  "name": "acme-design-system",
  "source": "./acme-design-system"
}
```